Minimizing latency is the reason to look at a vault's region when connecting Azure Key Vault to Claude Platform or Claude Enterprise through customer-managed encryption keys (CMEK). A team about to pick or create the vault for its key gets the lowest latency from two Azure regions, and either one will do: `northcentralus` or `eastus2`.